**Q: Got a consumer key and consumer secret from our Salesforce admin. Claude's form says "OAuth client ID." Which goes where?**

The consumer key is the client ID. To configure the Salesforce MCP connector for the Salesforce in Claude plugin (beta, all paid Claude plans, Salesforce-approved organizations):

1. In Claude, go to Organization settings > Connectors.
2. Select "Salesforce (Beta)."
3. Enter the External Client App's consumer key in the OAuth client ID field.
4. Enter the consumer secret in the OAuth client secret field.
5. Save.

You need Primary Owner or Owner access for the Claude organization to do this, and your Salesforce admin must already have turned on the Salesforce MCP server by following Salesforce's setup guide.